**Anyone have a template for error handling on a streamed call?**

*Hey folks, my Python bot crashes with a traceback whenever something goes wrong while Claude is replying. A skeleton I can adapt would be lovely.*

For the Claude API Python SDK, wrap the entire `with client.messages.stream(...)` block, including its `text_stream` loop, in a single `try:`. Follow it with three handlers in this order: `anthropic.APIConnectionError`, `anthropic.RateLimitError`, and lastly `anthropic.APIStatusError`.

```python
try:
    with client.messages.stream(
        model="claude-opus-5-6",
        max_tokens=64000,
        messages=[{"role": "user", "content": "Tell me a joke"}]
    ) as stream:
        for text in stream.text_stream:
            print(text, end="", flush=True)
except anthropic.APIConnectionError:
    print("\nConnection lost. Please retry.")
except anthropic.RateLimitError:
    print("\nRate limited. Please wait and retry.")
except anthropic.APIStatusError as e:
    print(f"\nAPI error: {e.status_code}")
```

An interrupted stream may leave incomplete content, so plan for partial responses too.